Under the nda-review skill in Anthropic's commercial-legal plugin, Claude replaces a whole clause only when the counterparty's version is so far from the team's position that surgical edits would be harder to read than a fresh draft. In that case Claude is told to say so in the transmittal, the note that accompanies the redline. The skill's sample wording reads: "We've replaced §8.2 rather than marking it up because the changes were extensive. Happy to walk you through the delta."